Before leaving an automated re-forecast to run against files stored on your own machine, make sure the machine is powered on, is not asleep, and has the Claude desktop app open. Claude needs all three to reach a local folder. This requirement applies to any Claude scheduled task that uses a folder on your computer.